Section 10.1.7 of the NIH/FDA clinical trial protocol template, included in the clinical-trial-protocol skill in Anthropic's healthcare repository, says that the type, frequency and extent of monitoring depend on a range of factors considered during the risk assessment. Its list includes the complexity of the study design, types of study endpoints, clinical complexity of the study population, and geography. It also includes the relative experience of the principal investigator (PI) and of the sponsor with the PI, electronic data capture, relative safety of the study intervention, stage of the study, and quantity of data.